**Is there a hidden flag or extra body field that unlocks prompt caching for Claude on the OpenAI SDK path?**

Prompt caching is not supported through the OpenAI SDK compatibility layer, the feature that lets an official OpenAI SDK call the Claude API. To use it, call the native Claude API.

Don't read a successful response as proof that a caching option worked, either, since the layer ignores most unsupported fields without returning an error. The layer is primarily intended for testing and comparing model capabilities, and prompt caching is part of the full feature set that the native Claude API offers. If caching is a requirement for your application, plan to send those requests natively.